**Why did my computer use screenshot get a validation error?**

*I thought Claude always downsizes big images for you. But when my agent sends back a large screenshot as a tool result, the API refuses it. Bug?*

That is expected behavior. Ordinary oversized images are resized by default, up to the API's request limits, but screenshots and zoom images returned to the computer use and browser use toolsets are an exception. When a `tool_result` image for those toolsets exceeds the model's limits, the Claude API rejects it with a validation error and does not resize it.

The limits depend on the model's resolution tier: an edge limit of 1568 pixels and 1568 visual tokens on the standard tier, or 2576 pixels and 4784 visual tokens on the high-resolution tier. Shrink the image in your application before returning it.